**Visual media in a playground entry**

Large media files are meant to be linked to rather than stored with an entry in Anthropic DevRel's claude-code-playground repository, and any binary assets that are included should stay small. The accepted forms are a short video, a GIF or a screenshot, and a link pointing to one also counts. This guidance belongs to the "Demo" section of `_template/README.md`, the template that authors copy as their entry's README.md.